**Can I treat the steps of an eval-driven Claude cost search as a to-do list and knock them out in whatever order is convenient?**

Work them in the given order. Every step holds its position because running it later would corrupt or waste the steps in between.

Caching health, Step 0, shows how this plays out. Suppose you compare several model and effort combinations first and only afterward find that `cache_read_input_tokens` was zero. Cache health gates the accuracy of cost measurements, so those comparisons can't be trusted and the effort spent on them is wasted. Checking first, and again after each lever change, avoids that.